The "Features of Claude" module, part of the Claude Academy course "Claude with Google Cloud's Vertex AI", covers four features: extended thinking, image support, citations and prompt caching. Prompt caching receives three lessons, titled "Prompt caching", "Rules of prompt caching" and "Prompt caching in action". The other three features have one lesson apiece, and a quiz on features of Claude closes the module.